**Checklist: taking a plugin from pilot to the whole organization (Plugins API, Python SDK)**

Work through these items when a group pilot is finished and everyone in your Claude Enterprise organization should get the plugin. An *installation setting* controls who can use an organization-owned plugin, and it can be set for the whole organization or for one group.

- [ ] **The key comes from the right organization.** The `write:plugins` scope reaches only the organization in which the Enterprise Admin API key was created. If your enterprise has several linked organizations, use a key created where the plugin lives. That can be one key holding both `read:rbac_groups` (for looking up group IDs) and `write:plugins`, or a second key created there for the writes.

- [ ] **The organization-wide value is set first.**

  ```python
  client = anthropic.Anthropic()

  setting = client.organization.plugins.installation_settings.update(
      "organization",
      plugin_id="plugin_01Hq3vX8kZcN2mB7pR4tY9wL",
      installation_preference="required",
  )

  print(f"plugin_id: {setting.plugin_id}")
  print(f"installation_preference: {setting.installation_preference}")
  ```

- [ ] **The team knows inheritance has ended.** After this call the plugin stops following its marketplace's default. To go back to that default later, remove the organization-wide setting.

- [ ] **The pilot group's setting is removed afterward.** Send `DELETE /v1/organizations/plugins/{plugin_id}/installation_settings/{target}` with the group's ID as `{target}`.

- [ ] **No stale group value remains.** For its members, a group's setting overrides the organization-wide value outright. With `required` set for the organization and `available` left on the group, the pilot members would remain on `available`.